A theater's lighting-cue exporter assumes each shell request from Claude holds a command and that only one arrives per reply. The Claude API's bash tool (`bash_20250124`) can also send a restart request, and one response can contain several `tool_use` blocks. A Python handler therefore loops and branches on each block's input; here `bash_session` is the application's persistent shell object:

```python
tool_results = []
for content in response.content:
    if content.type == "tool_use" and content.name == "bash":
        if content.input.get("restart"):
            bash_session.restart()
            result = "Bash session restarted"
        else:
            command = content.input.get("command")
            result = bash_session.execute_command(command)

        tool_results.append(
            {"type": "tool_result", "tool_use_id": content.id, "content": result}
        )
```

Both branches end in the same append, so every `tool_use` block gets exactly one `tool_result` carrying its ID. The exporter sends the entire list back in the next `user` message.